Mei runs a data migration script that takes a long time and prints a line as each table finishes or fails. She leaves it running in the background of her Claude Code session, and every few minutes she copies the newest lines into the conversation so that Claude can see how far it has come.

Claude Code has a tool for this kind of job. Version 2.1.98, dated April 9, 2026, added the Monitor tool, whose purpose is streaming events from background scripts. It fits Mei's case because her script runs in the background and produces events over time, not a single result at the end. She confirms with `claude --version` that she has 2.1.98 or later, then asks Claude to use the Monitor tool on the migration script instead of pasting output herself.